# How to query the multi-document agent and show its answer in Jupyter

These steps apply to the Python LlamaIndex pipeline in the Claude Cookbook "Multi-document agents" notebook (March 2, 2024). That pipeline has one `ReActAgent` (a reason-and-act tool-calling agent) per city article, uses `Anthropic(model="claude-opus-5-5")` for Claude Opus 5.5, and exposes everything through a top-level `query_engine`.

**1. Import the display helpers.**

```python
from IPython.display import HTML, display
```

**2. Send the question to the top-level engine.** You do not look up a city agent yourself. A single `query()` call is the entry point for the whole system.

```python
response = query_engine.query("Summarize about the sports teams in Boston")
```

**3. Check which agent took the question.** The engine is created with `verbose=True`, and the trace names the selected agent near the top:

```text
Retrieval entering Boston: ReActAgent
Retrieving from object ReActAgent with query Summarize about the sports teams in Boston
```

A Boston question that enters the Boston agent has been routed as intended.

**4. Expect several API requests.** With the root logger set to INFO, each sample query printed this line four times, although the agent called only one tool:

```text
HTTP Request: POST https://api.anthropic.com/v1/messages "HTTP/1.1 200 OK"
```

One line of your Python therefore does not equal one request to the Claude API.

**5. Render the answer.** The final text is stored in the `response` attribute of the returned object, and the notebook wraps it in a 20-pixel paragraph:

```python
display(HTML(f'<p style="font-size:20px">{response.response}</p>'))
```